**Answering an agent's call to your own tool**

An application that gives its own tool to an agent in Claude's Managed Agents learns about each call through an event. The incoming event is named `agent.custom_tool_use`. When the call is an allowed one, the application sends back the outcome in an event named `user.custom_tool_result`. Before any of this happens, the tool must be declared, and the place for that is the agent itself. The declaration sets the tool's `type` to `"custom"`. The prefixes are a handy reminder of direction: `agent.` for the call and `user.` for the reply.